An operations analyst at a travel agency has been handed a JSON dump of her organization's Claude limits and asked to label each block in plain English for a manager. Several blocks carry no model names, so she cannot tell what they govern.

The dump came from the Claude API endpoint `GET /v1/organizations/rate_limits`, and in that response the field `group.type` says what each entry's limits cover. There are six values:

- `model_group`: a family of models
- `batch`: the Message Batches API
- `token_count`: the Token Count API
- `files`: the Files API
- `skills`: the Skills API
- `web_search`: the Messages API web search tool

She reads `group.type` on each entry and applies the matching label. The blocks without model names are the five API-surface types, for which the `models` field is `null`.